**Organization administration features that reached the Python SDK on 2026-09-30**

Administrators gained many Admin API features in the Anthropic Python SDK on 2026-09-30: per-user usage and cost reports, Plugins and Plugin Marketplaces, removal of a plugin's org-wide installation setting, and Claude Enterprise analytics, spend limits and role-based access control (RBAC) groups and roles. Those came in version 1.10.0, which also moved the Organization API endpoints to general availability. An endpoint for listing spend limits was not part of that release; it followed the same day in version 1.11.0.